At the end of a long literature-survey session, a biotech tool's developer asks the agent to print the plan that it wrote at the start, and the agent cannot produce it.

The plan is a dynamic workflow in Claude Managed Agents (beta). The API does not return it, and the agent can only write it out again from its own context. The developer should look on the session's primary thread, the main agent's event stream, for an `agent.thread_context_compacted` event. After that event the agent may no longer have the workflow, which would explain the failure.

Having the agent repeat the survey won't help, because a new run has a new workflow. What remains readable is the phases in `workflow_run.created`, each thread's first input in `agent.thread_message_received`, and the `system` of each agent that the workflow defined.